`resource` is the parameter of the Anthropic SDK's Microsoft Foundry client that takes your Foundry resource name, from which the SDK constructs `https://{resource}.services.ai.azure.com/anthropic/`. It is mutually exclusive with `base_url`, which takes the full URL directly. With API key authentication, supply the key plus one of the two, as this Python example does:

```python
import os
from anthropic import AnthropicFoundry

client = AnthropicFoundry(
    api_key=os.environ.get("ANTHROPIC_FOUNDRY_API_KEY"),
    resource="example-resource",
)
```